**Q: One of our developers says their SSH remote session in Claude Desktop "just failed." What should I ask them for so I can figure out why?**

Ask for two things from the error card they see: its title, and the text that appears when they select **View details** on that card. Either one is what you look up to find the cause and the fix for a failed SSH remote session. A title such as "SSH host key verification failed" or "Your organization doesn't allow this SSH connection" points to a specific problem. Earlier versions of Claude Desktop can word a message differently, so the text on an older install may not match the current wording exactly.